`ZOOM_CLIENT_ID`, `ZOOM_CLIENT_SECRET`, `ZOOM_BOT_JID` and `ZOOM_SECRET_TOKEN` are the four secrets named in the Team Chat / Chatbot deployment guide of the partner-built Zoom plugin for Claude, found in Anthropic's knowledge-work-plugins repository. The guide says all four should be kept out of the repo. Two of them carry a chatbot label: `ZOOM_BOT_JID` is marked as being for chatbots, and `ZOOM_SECRET_TOKEN` is marked as being for chatbot verification.